**Q: My Claude Managed Agents agent needs to create a file, tweak a line in an existing one, and run a command. Which built-in tools cover that?**

Three tools from the prebuilt `agent_toolset_20260401` match those three jobs.

To create the file, the agent uses `write`, which writes a file to the local filesystem. For the small change, `edit` performs string replacement in a file, swapping one piece of text for another. Running the command falls to `bash`, which executes bash commands in a shell session.

If you configure tools individually, make sure all three are enabled. Those names are the values to use for `name` in the toolset's per-tool `configs` entries.